"Use when" introduces the triggers in an Agent Skill's `description`, and those triggers can refer to what the user requests or mentions. A Git Commit Helper Skill keys on a request, while a PDF Processing Skill keys partly on words that the user brings up. Claude uses this text to choose a Skill.

```yaml
description: Generate descriptive commit messages by analyzing git diffs. Use when the user asks for help writing commit messages or reviewing staged changes.
```

```yaml
description: Extract text and tables from PDF files, fill forms, merge documents. Use when working with PDF files or when the user mentions PDFs, forms, or document extraction.
```